**Which Claude Code marketplace host lets users fetch the catalog over HTTPS without `git`?**

Users who can reach a web address over HTTPS can add a Claude Code plugin marketplace's catalog without having `git`, provided the operator serves it as a file. The exemption from `git` covers the catalog itself. This hosting option is the hosted `marketplace.json` URL, and users add it from inside a session like this:

```text
/plugin marketplace add https://plugins.example.com/marketplace.json
```